Claude Sonnet 5.5, set to `high` effort, was the least expensive of the eight settings Anthropic measured on the DeepResearch Bench II research benchmark on November 3, 2026. It cost $1.11 USD per task across all 50 tasks and $1.13 USD on the 44 that were fully graded. Its score held nearly steady: 57.2% on 44 and 56.8% on 50, where refused or stopped attempts count as 0. It answered the four biology tasks in every run. On another task, a safety check that Anthropic adds to its own evaluations stopped one attempt.